A .zip holding all the files of one standalone Claude Design project costs nothing and uses none of a person's usage limits. Inside the open project, the starting button is "Share" for a project that hasn't moved to Claude and "Export" for one that has. Slide decks put the needed format under "More formats." The format to pick is "Project HTML," and "Project archive" should stay selected when the final "Export" is clicked.